**Q: Canopy spec: burndown and velocity charts. What gets plotted?**

Both charts belong to the reports dashboard in the build plan for Canopy, the JIRA-like app specified in Anthropic's archived repository `anthropics/riv2025-long-horizon-coding-agent-demo`.

The burndown chart puts sprint days on the X-axis and story points remaining on the Y-axis. It draws an ideal line in gray dashes and an actual line in the accent color, and it indicates scope changes. Hovering shows daily details.

The velocity chart is a bar chart covering the last 5–10 sprints. It compares committed versus completed story points and adds an average velocity line. Clicking a bar opens that sprint's details.